**Decision guide: the minimum Anthropic Java SDK version for an administration tool**

An internal tool that manages an organization through the Anthropic Java SDK needs a release recent enough for every operation it performs. Find each need below and take the highest version among them.

| The tool must work with | Version that added it | Released |
|---|---|---|
| Claude Tag endpoints (for Claude Enterprise organizations) | 3.3.0 | 2026-10-23 |
| Generally available (GA) methods for analytics, spend limits and role-based access control (RBAC) | 3.4.0 | 2026-11-02 |
| `user_profile_id` on External Keys and Workspaces | 3.4.0 | 2026-11-02 |
| Signing organization members out everywhere | 3.6.0 | 2026-11-05 |
| `reply_mode` in Claude Tag Slack channel settings | 3.8.0 | 2026-11-10 |
| Claude Tag metrics in the analytics summaries and users reports | 3.8.0 | 2026-11-10 |
| Update Bundle, which sets a Claude Tag Bundle's instructions | 3.9.0 | 2026-11-16 |
| Claude Code managed settings in the Admin API | 3.11.0 | 2026-11-19 |
| External Storage (Admin API beta) | 3.13.0 | 2026-11-23 |
| Compliance review cases, notices and items | 3.14.0 | 2026-11-24 |
| Google-managed data controls for Google Cloud projects and user profiles | 3.14.0 | 2026-11-24 |
| A shorthand for a federation rule's service account target | 3.14.0 | 2026-11-24 |

A tool that only reads analytics through GA methods can stop at 3.4.0, the release that also introduced the session error types `tool_use_limit_reached_error` and `compaction_limit_reached_error`. Adding Claude Code managed settings raises the floor to 3.11.0. External Storage arrived as a beta feature, so a team that limits itself to GA methods should weigh that row separately.